The Readwise plugin for Claude covers both finding and changing material in a user's library of Readwise highlights and Reader documents. Users can search the highlights and documents semantically. They can also save new documents, create new highlights, move documents and tag them. The plugin's Claude marketplace listing ends this series of actions with "etc.", so the five named actions are not a complete account of what it does.